The scientific question a trial sets out to answer is written with a verb of purpose: to assess, determine, compare or evaluate. The statement names a general aim like safety, efficacy or effectiveness, a specific aim like superiority to placebo, dose-response or an intervention's effect on disease incidence, disease severity or health behavior, or both. Such a statement is what the clinical-trial-protocol skill's FDA clinical protocol template, in the anthropics/healthcare repository, calls an objective.